**Q: Setup steps for review-only rules in Claude Code's Code Review?**

There are three steps, in this order:

1. Add a file named `REVIEW.md` at the root of your repository. It holds instructions for reviews alone, such as what to flag, at what severity, and what to skip.
2. Merge it.
3. Protect your default branch.

The third step is easy to overlook, and it affects the result. Some `REVIEW.md` instructions need the root file on a protected default branch, so they won't work from an unprotected one. Protecting the default branch is also what you should do before relying on any `REVIEW.md` placed in a subdirectory.